# Migration checklist: moving web fetch settings to Managed Agents

A Python application calls the Messages API with web search and web fetch (the tool that retrieves full webpages and PDFs). Both are listed in `tools`, each with its own `max_uses`, and citations are enabled on the fetch tool:

```python
client = anthropic.Anthropic()

response = client.messages.create(
    model="claude-opus-5-6",
    max_tokens=4096,
    messages=[{"role": "user", "content": "Find recent coral reef studies and analyze the best one"}],
    tools=[
        {"type": "web_search_20250305", "name": "web_search", "max_uses": 3},
        {
            "type": "web_fetch_20250910",
            "name": "web_fetch",
            "max_uses": 5,
            "citations": {"enabled": True},
        },
    ],
)
```

Check each web fetch setting before porting it to Managed Agents.

| Item | Messages API | Managed Agents |
| --- | --- | --- |
| Turning it on | Add a `web_fetch` tool to `tools` | On by default once the agent toolset is added |
| Where settings go | The tool definition | The toolset's `web_fetch` entry |
| Domain lists | Supported | Supported, with no paths |
| `max_content_tokens` | Supported | Supported |
| `max_uses` | Supported | Not available |
| `citations` | Supported | Not available |

- **Drop what cannot move.** Neither `"max_uses": 5` nor the `citations` setting above carries over, and Managed Agents lacks `cache_control` for web fetch too.
- **Model choice is open.** Web fetch is available on every model.
- **Know the retention terms.** The tool is eligible for zero data retention (ZDR), with restrictions for Covered Models; the listed endpoint is `/v1/messages` with the `web_fetch` tool. Versions from `web_fetch_20260209` onward use dynamic filtering, in which Claude runs code to filter fetched content, so by default they are ineligible for Legacy ZDR or EFS ZDR. Setting `"allowed_callers": ["direct"]` on the tool turns that filtering off. Website publishers might keep request data, such as fetched URLs, under their own policies.